Who opens the connection to a remote Model Context Protocol (MCP) server when an application has no MCP client of its own? On Claude Platform, the Messages API can do it directly and expose the server's tools to Claude. An application that depends on any part of the MCP specification other than tool calls is not covered, since nothing else is currently supported. The feature that provides this direct connection is the MCP connector, which is in beta.